Help articles for organizations using Claude on a Team or Enterprise plan are sorted by topic into seven groups. Someone with a billing question would open Billing, while an administrator could go to Admin management or to Analytics and usage. The remaining four groups are Plan overviews, Get started, Capabilities, and Security and compliance. All seven are sub-collections of one parent collection on support.claude.com, the Claude Help Center, and that parent is named "Team and Enterprise plans".